**Q: I'm planning an MCP prompt that takes an integer argument and writes a database row when the user runs it. That should be allowed, shouldn't it?**

Neither part fits. The `build-mcp-server` skill (`mcp-server-dev` plugin, anthropics/claude-plugins-official) lists three constraints on Model Context Protocol (MCP) prompts, the message templates that users pick as slash commands or menu items:

- **Arguments are string-only.** Numbers, booleans and objects aren't supported, so accept a string and convert it inside the handler.
- **The result is a `messages[]` array.** It can include embedded resources or images as well as text.
- **The handler has no side effects.** It only builds a message.

Take your integer as a string, and move the database write into a tool, which is the primitive suited to operations with side effects.